To learn whether an expense already has a receipt, the first place to look is the ledger's attachment field, because an attachment on the transaction is accepted as a receipt on file. Zoho Books exposes `has_attachment` on its invoices and expenses, and QuickBooks has `AttachmentCount`. Xero's field is `has_attachments`, with one condition: it comes back only when the request uses `include_line_items=true`. This ledger-first order is how Anthropic's month-end-prep skill, in the Small Business plugin, directs Claude to open its Step 5, the Receipts check.